A solutions consultant is registering a Zoom app that will read and edit documents, and he hopes to request one broad permission and be done. The Zoom Docs API does not work that way. Its scopes, the named permissions an app requests, are defined per operation and frequently use granular names.

The Zoom Docs reference in the Zoom plugin, found in Anthropic's knowledge-work-plugins repository, lists methods, paths and operation IDs, and it says to check the Zoom API Hub operation page for the exact scopes before implementation. His procedure is to list each operation the app will call, such as `QueryFileMetadata` (GET `/docs/files/{fileId}`) and `ModifyMetadata` (PATCH on the same path), then open each operation's page on the API Hub and note the scopes it names before he writes code.